Semantic search is the most common approach for finding relevant chunks in a RAG (retrieval-augmented generation) pipeline, such as one built with Claude on Google Cloud's Vertex AI. Chunks are the pieces of text extracted from a document. Semantic search relies on text embeddings, which are numerical representations of meaning, to capture what the user's question actually means and what each chunk actually means.